# A conversation about the `multiagent` field

Two engineers are setting up Claude Managed Agents, a beta API that uses the header `managed-agents-2026-04-01`.

**New hire:** I want our research agent to work with other agents. Where do I configure that?

**Senior engineer:** On the agent definition. You always create the agent first, and `multiagent` is one of the top-level CreateAgent fields, next to `model`, `system`, `tools`, `mcp_servers` and `skills`.

**New hire:** What goes inside it?

**Senior engineer:** A `type` of `multiagent_20261001` and up to three optional members named `workflows`, `subagents` and `advisor`. Each of them is `{type: "enabled"}` or `{type: "disabled"}`.

**New hire:** One of our old agents shows `coordinator` as its type.

**Senior engineer:** That is the older type, and an existing agent can still have it.

**New hire:** Suppose I send just the type and no members.

**Senior engineer:** Then `workflows` and `subagents` are on and `advisor` is off. If you enable `advisor`, you must also give it a `model`.

**New hire:** I drafted this to turn off inline agents under `subagents`.

```json
"multiagent": {
  "type": "multiagent_20261001",
  "subagents": {
    "type": "enabled",
    "predefined_agents": [],
    "inline_agents": { "type": "disabled" }
  }
}
```

**Senior engineer:** The API answers that with a 400. `inline_agents` is enabled unless you say otherwise, and disabling it is rejected when `predefined_agents` is empty. Put an entry such as `"agent_abc123"` in the list, or leave `inline_agents` enabled. An enabled `workflows` member follows the same rule.